**Do I add `thinking_tokens` to `output_tokens` on the Claude API?**

*Got this back. Is my billed output 505 or 668?*

```json
{
  "usage": {
    "input_tokens": 64,
    "output_tokens": 505,
    "output_tokens_details": {
      "thinking_tokens": 163
    }
  }
}
```

It's 505. In a Claude API response, `usage.output_tokens` is the billed figure, and the thinking is already inside it. The nested field `usage.output_tokens_details.thinking_tokens` tells you which share of that total went to Claude's reasoning. Here 163 of the 505 output tokens were thinking, and the other 342 were not. Summing the two numbers to get 668 counts the thinking twice. Use `thinking_tokens` to attribute cost, for instance to track what fraction of your output spend is reasoning.